**Science tools go quiet inside a shared project**

Jonas coordinates a small materials research group and set up a project that his teammates can all open. Inside it, Claude ignores the science tools that work fine in his ordinary chats.

His project uses the new version of projects (beta), and there Claude Science, itself in beta, doesn't work in shared projects yet. Jonas has two ways around this: use a project that's private to him, or start a new chat outside the project.

A related problem in the new version of projects (beta) has only the second fix. If a website or database lookup fails there, such as one that needs his saved API key, Jonas should start a new chat outside the project.